# Troubleshooting an ad performance recap in Claude Cowork

**The analysis stops at a table of metrics.** The prompt probably never asked what to do next. Ask Claude Cowork for "what worked, what didn't, and what we change" so that the analysis closes with a recommendation.

**The Slack digest is too long and goes unread.** Put a limit in the prompt. "Top three movers" holds the post to a length that the team will read.

**You send out a new deck each time the numbers change.** Ask Cowork to create a shared artifact that you can refresh from the underlying data. Stakeholders get a single link, which removes the need to re-send decks after a data update.

**The draft doesn't look or sound like your team's work.** There are two remedies. Place an example you like in the working folder, and Cowork matches its structure and voice. Alternatively, append "draft three versions with different angles" to the prompt and choose the strongest result.

**You can't find the outputs, or an input was left out.** Check the working folder, the one folder on your machine that you pointed Cowork at. The platform exports, the campaign brief, and last period's recap deck should all be inside it, because Cowork reads from there. The analysis, recap deck, and artifact link are written back to that folder too.

**Cowork isn't working with one of your systems.** Direct access comes through connectors, which you set up under **Customize → Connectors** in Cowork. Permissions and access are under your control, so confirm what you have granted.